A songwriting-assistant team writes a strict parser for the messages that Anthropic flags. It raises an exception on any value outside a hard-coded list, and the developer wants to know which fields to expect.

A message read in the beta Safety Cases API returns an object whose `type` is `compliance_review_item`. Its top-level fields are `item_id`, `organization_id`, `created_at`, `content_expires_at`, `workspace_id`, `actor`, `user_profile_id`, `read_reason` and `details`. A `read_reason` looks like this:

```json
"read_reason": { "type": "safeguards_review" }
```

Inside `details` are `type`, `message_id`, `model`, `content` and `content_unavailable_reason`.

The hard-coded lists need loosening in three places. Anthropic can introduce new types for `actor`, `read_reason` and `content_unavailable_reason`, so the parser should accept a type that it doesn't recognize rather than raise an error.